An old `utils.js` file sits at the center of Mei's web app. It works, yet it is written in a dated style and nobody wants to touch it for fear of breaking something. Claude Code's refactoring workflow updates old code to modern patterns in four steps. Mei first identifies legacy code:

```text
find deprecated API usage in our codebase
```

She then asks Claude Code for recommendations:

```text
suggest how to refactor utils.js to use modern JavaScript features
```

To apply the changes safely, she states that behavior must stay the same:

```text
refactor utils.js to use ES2024 features while maintaining the same behavior
```

The last step verifies the refactoring:

```text
run tests for the refactored code
```